Losing the Claude Platform docs MCP server, whether its tools are missing or a call to one of them fails, does not cut an agent off from the Claude API documentation. An address such as `https://platform.claude.com/docs/en/about-claude/pricing.md` ends in `.md` and returns Markdown when requested directly. The agent should attempt the request instead of presuming it is blocked, using either a web fetch tool or `curl`.